**A tour of an EFS bucket, prefix by prefix**

Suppose you open an Amazon S3 bucket that serves as customer-owned storage for Enterprise Frontier Safeguards (EFS, in beta). This feature keeps a workspace's Sealed Safety Data in your own AWS account, and Anthropic works in the bucket through IAM roles. Here is what four of those roles do in the prefixes you will see.

**`slab/` and `media/`.** Sealed Safety Data arrives here through the `ingest` role, which holds `kms:GenerateDataKey` and `kms:Decrypt` on the bucket's KMS key. The `read` role reads and lists both prefixes with `kms:Decrypt` alone.

**`slab-manifest/`.** The `read` role reads and lists this prefix too. The `maintenance` role reads, writes, and adds delete markers here, as it does under `slab/` and `media/`, and it never removes an object version.

**`inventory/`.** The `maintenance` role reads the inventory reports. It lists this prefix and the three above, reads the bucket's configuration, and can list unfinished multipart uploads across the whole bucket. Its key permissions match those of `ingest`.

**`safeguards-data/`.** Paths such as `safeguards-data/slab/` repeat the prefix names one level down. What `ingest`, `read`, `maintenance`, `media-erasure`, and `verify` may do at a prefix, they may also do at its counterpart here. The lifecycle rules and bucket policy reach these paths as well.

**The `review-` prefixes.** The `review` role, with `kms:GenerateDataKey` and `kms:Decrypt`, writes, reads, and lists Safety Cases in `review-cases/`. It writes summaries to `review-summaries/` and Safety Notices to `review-notices/`, and it can permanently delete all three kinds of object. Your team's responses sit in `review-responses/`, where the role reads and lists but can't write, change, or delete. It can't read a Transcript.